Nonprofits can hand over financial documents in whatever format they have, with no reformatting, and funders still receive standardized profiles fitted to their own criteria and values. The step in between is done by Claude, which pulls out the key metrics and arranges them. This is how the Patrick J. McGovern Foundation's case study for Claude Enterprise explains the workings of Grant Guardian, the foundation's financial review tool.